**Questions and Answers: Wrapping a Claude Ticket Classifier for Deployment**

*Why deploy a prompt that hasn't been proven yet?*
Performance is difficult to gauge any other way. A test production setting plus evaluations shows how a Claude ticket routing prompt behaves, and optimization is frequently needed before it is production ready.

*What shape should the wrapper have?*
It takes the ticket as a string and returns a summary and an intent, the category used for routing. Python code can call it `classify_support_request(ticket_contents)`. C# code would use `ClassifySupportRequest()`, while TypeScript, Go, Java and PHP would use `classifySupportRequest()`.

*We already have a traditional ML classifier. Does that change anything?*
Yes. Give the new function the existing automation's signature.

*What does the request look like in the Python SDK?*
With `classification_prompt` holding the instructions and ticket text, it targets Claude Haiku 5.5 at low effort:

```python
client = anthropic.Anthropic()
DEFAULT_MODEL = "claude-haiku-5-5"

message = client.messages.create(
    model=DEFAULT_MODEL,
    max_tokens=2048,
    output_config={"effort": "low"},
    messages=[{"role": "user", "content": classification_prompt}],
    stream=False,
)
```

*Why is streaming off?*
The summary and intent are pulled from the finished response all at once, so the code waits for the full reply.

*How are the two values pulled out?*
The prompt has Claude wrap each in XML tags, and a regular expression captures each one. With the reply text in `summary_and_intent`:

```python
intent_match = re.search(r"<intent>(.*?)</intent>", summary_and_intent, re.DOTALL)
intent = intent_match.group(1).strip() if intent_match else ""
```

Swapping in `<summary>` tags retrieves the summary, and either value is an empty string if its tag is not found.